**Q: I deleted the Secrets for our compromised Claude Enterprise MCP tunnel, but `mcp-tunnel-setup` pods from a failed setup are still hanging around. We deploy the Helm chart through Argo CD. How do I clear them?**

Remove the failed setup Job together with its objects. This command applies when the Job or its pods remain after you delete the credentials:

```bash
kubectl delete job,sa,role,rolebinding,netpol -n mcp-tunnel \
  --field-selector metadata.name=mcp-tunnel-setup
```

With Argo CD, an object may stay even after that. In that case, remove its `argocd.argoproj.io/hook-finalizer` finalizer, for example with `kubectl edit`.

The command assumes the install name `mcp-tunnel`. For an install with another name, use that name in its place, and run the command in the install's own cluster context.